**Claude Enterprise MCP tunnel on Docker Compose: second tunnel client never logged `relay authenticated` during a connect token switch, even on a second check. How do I clean it up?**

Stay in the shell that you used for the switch. The recovery commands use `NEW`, the variable holding the second client's container ID, which was set there:

```bash
OLD=$(docker compose ps -aq tunnel-client)
docker compose up -d --no-deps --no-recreate --scale tunnel-client=2 tunnel-client
NEW=$(docker compose ps -aq tunnel-client | grep -v "$OLD")
```

Read the cause from its logs first, then remove the container:

```bash
docker logs "$NEW"
docker rm -f "$NEW"
```

The old tunnel client keeps serving meanwhile. After removal, restore the old token in `data/connect-token` if the fix will take time, correct what failed, and repeat the switch.